**Got `schema_enforcement_failed` on a message thread. Safe to execute the tool calls and continue?**

No to both. On models later than Claude 5.5, a response that doesn't match your schema can stop with `schema_enforcement_failed`. This is rare. If you're streaming and part of a strict tool call has already been sent, the failure can arrive as an `error` event instead.

On a Claude API message thread (the beta feature where the server holds the conversation and you send only new messages), leave that response's tool calls unexecuted and don't continue the thread. That holds even when the API stored the response. Apply the same two rules when a stream drops on a request that uses a strict tool or a JSON output format.